Rosa runs IT for a logistics company whose staff use Claude every day. Her team already creates and looks after encryption keys for its other cloud systems, and she wonders whether the data in Claude could be encrypted with a key that her company made itself.

The Anthropic feature that answers this is CMEK, short for customer-managed encryption key. With CMEK, the organization provisions an encryption key in its own AWS KMS, Google Cloud KMS, or Azure Key Vault, and Anthropic uses that key to encrypt certain data in Claude. The word "certain" matters, because CMEK covers particular data, such as chats, projects, and files, and it comes with limitations. It is offered to eligible organizations on Enterprise plans and the Claude Platform, so Rosa's first step is to establish whether her company is eligible.